Swapping `CC-1042` for a different code on a Claude project works on the web even when the tag is mandatory, but clearing the code entirely does not. That behavior marks a required tag in project tags, a beta feature on Claude Enterprise plans for tracking spend by code. The web restriction doesn't guarantee that the value stays in place, because removal remains possible through the Admin API (beta), the interface that lists tags, adds values to a tag's list and sets a project's tags.